**Q: The API gives "unrestricted" for a Workspace's allowed inference geos, so in the Anthropic Terraform provider I'd compare `allowed_inference_geos` to that plain string, yes?**

No. In the `anthropic_beta_workspaces` data source, `allowed_inference_geos` is a list of strings holding the permitted inference geo values. The API value "unrestricted", which means all geos are allowed, appears as the one-element list `["unrestricted"]`.

The attribute sits inside each Workspace's read-only `data_residency` configuration, next to two strings. `default_inference_geo` is the inference geo applied when requests omit the parameter, and its available values are "global" and "us". `workspace_geo` is the geographic region for workspace data storage. Its only available value is "us", and it is immutable after creation.